Hana, a technical writer, has drafted a short how-to for Ruby developers using the `anthropic` gem. Her first instinct is to paste it into the repository's front page, or at least to add a link there pointing to a guide file she would commit alongside it.

Neither fits the rules in the anthropic-sdk-ruby `CLAUDE.md`, which keeps documentation out of `README.md`. Contributors don't add documentation there, and they don't add links to individual docs pages or to Markdown guides in the repository. The README has a fixed scope: it covers installation, a first request and the requirements, and it links to the docs site once.

The guide names the right destination: documentation goes on platform.claude.com/docs. Hana leaves `README.md` unchanged and treats her how-to as material for that site.